Nadia looks after thirty laptops at a small veterinary chain using device management alone. She wants Claude Desktop to carry the clinic's name and to offer history import, but she has no wish to run a separate configuration server just for that.

She does not need one. Claude Desktop v1.25927.0 (2026-08-04) let `claudeAiImport`, `deploymentDisplayName`, and `deploymentDisplaySubtitle` accept values from MDM and from a local configuration file, as well as from a bootstrap server (a server that delivers remote configuration). Nadia can push the three keys by plist or registry, or write them to a local JSON file:

```json
{
  "deploymentDisplayName": "Riverside Vets",
  "deploymentDisplaySubtitle": "Clinic assistant",
  "claudeAiImport": {
    "enabled": true
  }
}
```

The `enabled` subfield, which turns history import on and defaults to `false`, arrived in v1.28929.0 (2026-08-11), so this file calls for that release or later.